**`custom3p_reply_rated`**

`custom3p_reply_rated` is the record that Claude Desktop on third-party (3P), version 20.3155.0 or later, exports each time a user rates a reply in the Claude tab with **Good response** or **Bad response**. It contains the rating, the reason that the user picked, and the comment that the user typed, but not the conversation. The record is exported even when content capture (`otlpContentCapture`) is off. Ratings go to the organization's collector, not to Anthropic.